Tomás has a claude.ai account and also keeps an API key exported in his shell for other scripts. When he tries to turn on speaking his prompts in the Claude Code CLI, he gets `/voice needs a Claude subscription`.

The `/voice` command, which enables voice dictation in Claude Code, is available only while a claude.ai account is the active sign-in. That message and `/voice isn't available with <provider>` both point to this condition. Someone who isn't signed in with a claude.ai account runs `/login`.

Tomás has a different problem: other credentials outrank a claude.ai sign-in. `ANTHROPIC_API_KEY`, `ANTHROPIC_AUTH_TOKEN`, an `apiKeyHelper` setting, or a third-party provider each takes precedence when in use. He removes `ANTHROPIC_API_KEY`, restarts Claude Code, and runs `/voice` again.